**The self-hosted Agent Proxy on a Google Cloud VM or in GKE**

Claude Code's self-hosted Agent Proxy, running on a Google Cloud VM or in GKE, gets its Google Cloud identity from the metadata server unless the `GOOGLE_APPLICATION_CREDENTIALS` environment variable is set. It uses the VM's attached service account, or the Kubernetes service account's identity with Workload Identity. In GKE, set up Workload Identity for the proxy's Kubernetes service account, because without it the proxy can use the node's service account.